The native install is the recommended Claude Code installation to keep when a machine has more than one. It lives at `~/.local/bin/claude` on macOS and Linux and at `%USERPROFILE%\.local\bin\claude.exe` on Windows. Multiple installations, for example a native one beside an npm, Homebrew or WinGet copy, can cause version mismatches or unexpected behavior. If you find several, keep only one and remove the extras.